Two colleagues, one a physician and one a chartered analyst, are co-authoring a first report on a biotech company. Their team assistant asks how to credit them on the front page and what the banner above the main text should say.

The report template in the initiating-coverage skill, part of the equity-research plugin in Anthropic's anthropics/financial-services repository, covers both. The research analysts block at the top left of Page 1 gives each analyst's name, credentials (such as Ph.D., CFA or M.D.), email and phone:

```
[Name], [Credentials (Ph.D., CFA, M.D., etc.)]
[Email] | [Phone]

[Name 2], [Credentials]
[Email] | [Phone]
```

The banner is the gray header bar. It states the rating first and follows it with fixed wording:

```
[OUTPERFORM / NEUTRAL / etc.] RECOMMENDATION / COMPANY UPDATE
```